**I need to convince my team lead that a daily Claude debugging workflow is worth building. What do we actually gain?**

Automated debugging, where a daily GitHub Action has Claude analyze production logs and propose fixes, brings five benefits:

- **Proactive monitoring:** errors are caught before you are even aware they exist.
- **Time savings:** manual log hunting and debugging sessions are eliminated.
- **Clear documentation:** each fix comes with a detailed explanation.
- **Review process:** pull requests let your team verify fixes before merging.
- **Continuous improvement:** the workflow runs automatically and catches new issues as they arise.

Setup involves AWS permissions for CloudWatch access and repository write permissions for creating pull requests.